**Q: Any reason to map the `tenant` claim in my Google Cloud provider for Claude Tag?**

It's optional, and it's useful if you want to grant IAM roles to all of your organization's agents at once. Add the standard Google attribute mapping `attribute.org` = `assertion.tenant`, then grant roles to one principal set, using your own project number, pool ID, and organization ID:

```text
principalSet://iam.googleapis.com/projects/123456789/locations/global/workloadIdentityPools/claude/attribute.org/<your organization ID>
```

The `tenant` claim carries the same organization ID as the token's subject. That makes the attribute condition `attribute.org == "<your organization ID>"` the subject prefix check in claim form: like the prefix check, it admits every Claude Tag agent in your organization to the workload identity pool.